# Worked example: counting thinking tokens behind a LiteLLM gateway

A team streams Claude Sonnet 5.6 responses through a LiteLLM proxy. Long thinking keeps timing out on `/chat/completions`, and the team also wants a progress counter.

**The timeout.** While Claude thinks, the Claude API sends text-free events to keep the stream open. LiteLLM's OpenAI-format routes drop them, and hiding summaries in the app does not remove the risk. The team has three remedies: a higher client timeout, the `/v1/messages` route in LiteLLM, or `sse_keepalive_ping_interval_seconds` set to `15` under `litellm_settings` in the proxy's configuration file. One is enough, and the team picks `/v1/messages`.

**The counter.** The `thinking-token-count-2026-05-13` beta header makes the Claude API attach `estimated_tokens` to `thinking_delta` events:

```sse
event: content_block_delta
data: {"type":"content_block_delta","index":0,"delta":{"type":"thinking_delta","thinking":"","estimated_tokens":150}}
```

Suppose that four events carry these illustrative values:

| `estimated_tokens` | Running total |
| --- | --- |
| 150 | 150 |
| `null` | 150 |
| 200 | 350 |
| 90 | 440 |

Each number approximates the reasoning tokens since the last estimate, and `null` adds nothing. The counter ends at 440, which is a progress figure only. Billed tokens come from `usage`.

**One more case.** The team assembles content blocks from the stream in its own code. An estimate event may belong to a `redacted_thinking` block, an encrypted block that lacks a text field. The handler adds that estimate to the total and makes no attempt to append text.